**Onboarding memo: where our team does interface work with Claude**

Welcome to the product team. New colleagues usually ask which Claude resource to open for which design job, so here is how we divide them.

*Generating interfaces through the Claude API.* Our prototype generator calls Claude Opus 4.6. That model, like Claude Opus 4.5, is strong at frontend design and builds complex web applications for real use. Left without direction, though, models can settle into the generic style that users have labeled "AI slop". We therefore keep Anthropic's sample `<frontend_aesthetics>` snippet in the system prompt, which pushes Claude toward distinctive and creative results.

*Reviewing motion.* We ship both plain HTML pages and React components, and the snippet treats them differently:

```text
- Motion: Use animations for effects and micro-interactions. Prioritize CSS-only
solutions for HTML. Use Motion library for React when available. Focus on high-impact
moments: one well-orchestrated page load with staggered reveals (animation-delay)
creates more delight than scattered micro-interactions.
```

For an HTML page, CSS alone is the first choice. For React, the Motion library applies only where it is available. In either case, a single well-staged page load counts for more than small effects sprinkled everywhere.

*Exploring designs by hand.* Designers who want to work outside the API use Claude Design. It provides a canvas and design tools, and Claude produces designs there and revises them interactively.

*Reading further.* The complete frontend-design skill definition is public on GitHub. Look in the `anthropics/claude-code` repository at `plugins/frontend-design/skills/frontend-design/SKILL.md`.